An operations director at a publishing house rewrites the company-wide instructions for Claude and picks a new default model. She hopes editors get both without closing Claude Desktop mid-deadline.

The publisher delivers settings through a bootstrap server, an HTTPS endpoint that returns each user's configuration. In Claude Desktop 20.24353.0 or later, changes to these need no restart:

- `organizationInstructions`, `defaultModel`, `disabledBuiltinTools`
- `isLocalDevMcpEnabled`, `isDesktopExtensionEnabled`, `isDesktopExtensionSignatureRequired`
- `sshHostAllowlist`, unless the key is removed or the list emptied
- the sensitivity labels of the local Microsoft 365 connector
- many changes to managed MCP servers

This holds only if the response doesn't also change a setting that needs a restart. Turning off local MCP servers or extensions while a Code session has work running still makes the app ask for a restart. Her two edits touch `organizationInstructions` and `defaultModel` alone, so editors on that version keep working.